client-report is one of the components included in Meeting Prep Agent, a plugin in the Claude marketplace. The plugin's listing says that it generates professional client-facing performance reports. These reports contain portfolio returns, allocation breakdowns and market commentary, and they are described as suitable for quarterly or annual distribution. Among the phrases that trigger the component is "client report".